Kwame supports a forty-person design studio and has been walking from desk to desk, typing the same connection settings into each copy of the Claude desktop app.

He doesn't have to. For Claude Desktop on 3P (Claude Desktop set up with a third-party inference provider), the Claude Platform on AWS provider can be configured in four places: inside the app, through MDM (mobile device management), with a bootstrap server, or in the Enterprise Admin Console.

To reuse the setup he already has working on one machine, Kwame opens the in-app configuration window (**Developer > Configure Third-Party Inference…**), clicks **Export**, and deploys the resulting file with MDM.

If that configuration uses **Static API key**, the exported file contains the key in plain text and puts it on every device. For many devices, AWS sign-in or a helper script that prints a short-term key is the right choice.